**Q: A teammate reviewing my Claude Code plugin said I shouldn't hardcode the path to my hook script and should use `${CLAUDE_PLUGIN_ROOT}`. Are they right?**

They are. Anthropic's hook-development skill, part of the plugin-dev toolkit, says to always use `${CLAUDE_PLUGIN_ROOT}` in hook commands, and the reason it gives is portability. The variable holds the plugin's directory and is available to command hooks, the hook type that executes bash commands. A path built on it points to a location inside the plugin. The skill shows the pattern like this:

```json
{
  "type": "command",
  "command": "bash ${CLAUDE_PLUGIN_ROOT}/scripts/validate.sh"
}
```

Here bash runs `validate.sh` from the `scripts` folder under the plugin directory.